**Q: Patent agent here. What label goes on my outputs from ip-legal?**

It depends on the matter. If you identify as a registered patent agent during setup, the cold-start-interview skill in Anthropic's claude-for-legal ip-legal plugin has outputs marked in two ways. Work on matters "reasonably necessary and incident" to patent prosecution before the USPTO is marked as privileged. Work outside USPTO practice, such as trademark, copyright, open source, trade secret, contracts or general advice, carries this label:

```
CONFIDENTIAL — NOT PRIVILEGED
```

Those outputs are also flagged for you to bring to a supervising attorney before relying on them. The skill bases the split on the patent agent-client privilege recognized in *In re Queen's University at Kingston*, which it says doesn't reach non-USPTO work.